# Worked example: reading a project record from the Claude Compliance API

An administrator wants to know what a project is for, who can see it and whether it has been deleted. The request goes to the Claude Compliance API's "Get project details" endpoint, with the compliance API key sent as a Bearer token. The endpoint also lists an optional `x-api-key` header, which this call leaves out.

```bash
curl https://api.anthropic.com/v1/compliance/apps/projects/$PROJECT_ID \
    -H 'anthropic-version: 2026-10-21' \
    -H "Authorization: Bearer $ANTHROPIC_COMPLIANCE_API_KEY"
```

Suppose the response includes these fields:

```json
{
  "name": "Q3 Product Launch",
  "description": "Planning and research for the Q3 launch",
  "instructions": "Focus on concise, actionable answers.",
  "href": "https://claude.ai/project/3c9d2e1f-7a6b-4c58-9d3e-2f1a7b6c5d48",
  "is_coordinated": false,
  "is_private": false,
  "deleted_at": null,
  "organization_uuid": "a1b2c3d4-e5f6-4789-a012-3456789abcde",
  "tags": {"cost_code": "CC-100"}
}
```

The `name` and `description` state the purpose, and `instructions` shows the project's custom prompt. The `href` opens the project in claude.ai, though for another project it could be null.

Because `is_private` is false, all organization members can see the project. A true value would restrict it to the creator and specified collaborators. The null `deleted_at` shows that no end user has deleted it, since a deletion would put a date-time there. Both readings depend on `is_coordinated` being false: a project where it is true (its conversations being remote sessions) always has `is_private` true and `deleted_at` null.

The owning organization is given by `organization_uuid`, which the administrator records in place of the deprecated tagged ID, `organization_id`. One tag came back, with the key `cost_code` and the value `CC-100`. Had `tags` been empty, the project might still have had tags, because the map is also empty when tags aren't served for a project.